**Question:** Say I'm digging through older Model Context Protocol proposals and one is marked "Superseded". Was it thrown out, or what happened to it?

**Answer:** A newer proposal took its place. In the Model Context Protocol (MCP), major changes are put forward as Specification Enhancement Proposals (SEPs), and Superseded is the status for a SEP that has been replaced by a newer SEP. That differs from Rejected, where the Core Maintainers rejected the proposal, and from Withdrawn, where the author withdrew it. A Superseded SEP has a replacement, and once you know the replacement's number you can reach it at `/seps/<number>` on the MCP documentation site.